**Keeping an existing token rotation integration running**

An integration that already rotates MCP tunnel tokens through the Claude Admin API does not break at once, even though its endpoint, `POST /v1/organizations/tunnels/{tunnel_id}/rotate_token`, is deprecated in favor of `/v1/tunnels` on the Claude API. It continues to work for the length of the migration window that precedes the endpoint's removal. During that time it uses the `org:manage_tunnels` scope and this beta header:

```
anthropic-beta: mcp-tunnels-2026-05-19
```